The file `skills/rtms/examples/rtms-bot.md` is an example guide in the rtms skill of the partner-built Zoom plugin, which lives under `partner-built/zoom-plugin` in Anthropic's GitHub repository anthropics/knowledge-work-plugins. Titled "RTMS Bot (Real-Time Media Streams)", it explains how to build resilient RTMS bots. Such bots access a Zoom meeting's audio, video, transcription, screen share and chat, and they do it without joining the meeting as a visible participant.